# What browser agents inherit from computer use

Claude has two related tools for operating software. The computer use tool controls a whole desktop through screenshots and coordinates alone. The browser use tool, declared as `browser_toolset_20260801` in a Messages API request, stays inside webpages and adds a second way of seeing them: the page's structure, including its accessibility tree, elements, forms and tabs. The code in your application that carries out Claude's browser calls is called the executor.

Structure does not always replace vision. An element reference, such as `ref_3`, is a handle that points to one element on the page, and these references are best-effort. A virtualized list, an interface drawn on a canvas, or a page that re-renders as it scrolls might not offer stable ones. On such pages Claude, on the models that support the tool (Claude Opus 5.5 is one), falls back to screenshots and coordinate clicks. Images have a price: each screenshot or zoom image returned in a tool result is billed as image input. Text results, such as accessibility trees, page text, and console or network entries, consume tokens too. Both come on top of the tokens for the toolset definition.

The general limitations of an agent also carry over from computer use to browser use. There are three: latency, vision accuracy and the risk of prompt injection. The last matters because everything a live page supplies is untrusted input.

The advice carries over along with the limits. Anyone writing a browser executor can apply the computer use tool's guidance on optimizing model performance with prompting, on managing screenshot history, and on implementation best practices, which cover action delays, action validation and logging.